Two MCP servers may each expose a tool with the same name, yet one Claude Managed Agents (beta) agent cannot declare two custom tools named alike. The SDK's MCP helpers, used in a self-hosted sandbox worker, keep the servers' names, so they leave the clash in place. The fix is to write your own wrapper: it carries a prefixed name and still invokes the original tool name on the MCP server.